Roughly 460 tools spanning the Brightcove video platform are available through one connection to Claude, and they do not all run the same way. A tool that changes or deletes data carries a destructive marking, so the assistant asks the user to confirm first, whereas a tool that only reads runs right away. This behavior is described in the Claude marketplace listing for the server that provides the tools, the Brightcove MCP server.